**An approval failure that retrying does not fix**

A call that approves a directory connector for a Claude Enterprise organization through the Admin API can fail because the number of connector requests exceeds what the endpoint can read in a single call. Sending the same request again does not solve this. The useful information is in the error message, which names the filter that narrows the call, if one exists. The Approve Connector Request endpoint reports this case as HTTP 400 with error code `too_many_connector_requests`. The Connectors API is in beta, and neither Claude Console organizations nor organizations with HIPAA readiness enabled have access.